# Scenario: a retired worker key authenticates again

Suppose a team running self-hosted Claude Managed Agents on Kubernetes backed up its database on Monday, revoked an environment key on Tuesday, and restored Monday's backup on Wednesday. Environment keys are the credentials that workers authenticate with, and they revert along with the database. The key revoked on Tuesday is valid again, and any key created after Monday is gone.

The on-call engineer may meet this reversion before touching a key. If `helm upgrade cma-server kubernetes/server/chart --namespace cma-server -f cma-server-values.yaml --wait` fails while the servers are ready, the thing to check is the environment key of the dispatcher (the component that manages sandboxes), which might be newer than the backup.

To reach the restored server, she forwards its port and leaves the command running. `$server` holds the name of the server's Deployment.

```bash
kubectl -n cma-server port-forward --address 127.0.0.1 svc/$server 8400:8400
```

She opens a second terminal, points her client at the server, and works there from then on. In the top directory of the old release's archive she lists keys, once for each environment ID that `ant beta:environments list` returns:

```bash
echo "$ANTHROPIC_API_KEY" | ./cma-server-admin list-keys \
  -base-url http://127.0.0.1:8400 -env env_01595EKxaaTTGwwY3kyXdtbs \
  -key-file - -all
```

She finds Tuesday's key in the list and revokes it again, passing its ID as `-key-id`:

```bash
echo "$ANTHROPIC_API_KEY" | ./cma-server-admin revoke-key \
  -base-url http://127.0.0.1:8400 -env env_01595EKxaaTTGwwY3kyXdtbs \
  -key-id etok_01AbCdEfGhIjKlMnOpQrStUv -key-file -
```

Every other key that the team had revoked since Monday gets the same command.